**The `message-threads-2026-08-12` beta header**

`message-threads-2026-08-12` is the beta header value for message threads, the Claude Messages API feature that stores a conversation on the server briefly so that later requests send only new messages. The header is required on every request of a thread. That covers the create request that starts the thread and each continue request after it.

```
anthropic-beta: message-threads-2026-08-12
```